The "Confirm it's you" screen of Claude's two-step verification by text message can't be passed without the texted code. Claude's Support team can't turn off two-step verification for a user or sign them in without one. If the phone or SIM card was lost but the number still belongs to the user, the mobile carrier can usually move it to a new SIM card so codes arrive again. Any browser or app that is already signed in should keep working for now, so the user shouldn't log out of it.